Solve Intelligence uses Claude for invalidity work, in which a team must show that a patent's claims aren't new. According to Anthropic's case study, Claude interprets the claims, generates search strategies, reviews candidate references, traces citation networks and tests each document against individual claim limitations. Teams schedule the run off-hours or overnight. The attorney returns to cited analysis and decides what holds up and what to tell the client.